Kwame built his own review mode for Claude Code and uses it everywhere. In one repository at his new job, selecting it produces instructions he doesn't recognize.

The cause is a name clash between output styles, the Markdown files of instructions that adjust how Claude works. Styles in `~/.claude/output-styles/` are available in every project on the machine, but when a project has a style with the same name in `.claude/output-styles/`, Claude Code uses the project's style. Kwame's new team committed one named like his. Giving his style a different name avoids the clash, and he needs to restart Claude Code afterward because the terminal reads styles at startup.

Claude Code offers three ways to select a built-in or custom style: run `/output-style` in a session, run `/config` in a session, or set the `outputStyle` key in settings.